**Q: I upgraded our Claude Code self-hosted runner to 2.1.268, so it wipes session directories automatically now, correct?**

No, the cleanup is opt-in. Claude Code 2.1.268 added the `--remove-session-state` flag to `claude self-hosted-runner`, and that flag is off by default. Upgrading alone does not turn it on, so you have to pass it yourself:

```bash
claude self-hosted-runner --remove-session-state
```

With the flag enabled, the runner deletes each session's per-session directories under `<base-dir>/_sessions/`. The deletion happens at the point when that session ends.